**Am I right that an MCP server list in the Claude Office add-in manifest goes to the whole organization? Also, how do I get the JSON past the shell?**

You're right. Setting `mcp_servers` in the manifest applies one list org-wide. Per-user lists belong in the bootstrap endpoint, the HTTPS service you host that returns per-user JSON to the add-in at startup.

As for the shell, the value is JSON inside a shell argument, so wrap it in single quotes when passing it to `build-manifest.mjs`, the manifest script in the `claude-for-msft-365-install` plugin:

```bash
mcp_servers='[{"url":"{{gateway_url}}/deepwiki/mcp","label":"DeepWiki","headers":{"Authorization":"Bearer {{gateway_token}}"}}]'
```